An investor relations manager is about to send each investor a statement of their balance in the fund. She worries that one of them might disagree with the fund's valuation figures and that the investor will be the first to notice.

Anthropic's guide "The AI investment firm" describes a check for this moment. Before distribution, Claude ties every capital-account statement to the net asset value (NAV) pack and flags mismatches. The check covers every statement, and it takes place before the statements go out, so the manager sees the flagged mismatches ahead of distribution.

This step is part of the guide's use case on checking the fund administrator's NAV. That use case also has code reconcile positions, prices, accruals, and fees against the administrator's NAV, while agents propose a root cause for each break they find there.